Copying a token replacement command unchanged works for a Claude Enterprise MCP tunnel install only when the install matches what the command expects. On Docker Compose, your shell should be in that install's deployment directory. On Helm, the commands are written for `values.yaml` and for the name `mcp-tunnel`. With a different install name, substitute it throughout the procedure and on linked pages, for example in `-n mcp-tunnel` and `app.kubernetes.io/instance=mcp-tunnel`. A step that states something different overrides these rules.